The `Advice` block that Claude Code's `claude plugin validate` prints (v2.1.295 or later) about a README with no marketplace install line clears in two steps. Paste the suggested line into the README that the block names, then run `claude plugin validate` again in your shell. One exception applies: a suggestion containing the placeholder `<owner>/<repo>` won't clear the advice if pasted unchanged, so the real marketplace source has to be obtained first.